NumbersGame Ramp's Claude marketplace listing describes how the plugin, which lets accounting firms read clients' Ramp businesses, handles data. It states that Numbers Game does not store Ramp records; instead they are read at the moment the user asks and then passed to Claude. The listing adds that employees' email addresses, phone numbers and bank details are never passed on.